**A minimal `output_config` for Claude structured outputs, line by line**

This `output_config` value asks the Claude Messages API for a JSON object with a single mandatory string:

```json
{
  "output_config": {
    "format": {
      "type": "json_schema",
      "schema": {
        "type": "object",
        "properties": { "city": { "type": "string" } },
        "required": ["city"],
        "additionalProperties": false
      }
    }
  }
}
```

`format` declares the type `json_schema`. Under `schema`, `properties` defines `city` as a string, `required` makes it mandatory, and `additionalProperties` is set to `false`. Rely on the returned JSON only after checking that `stop_reason` equals `end_turn`, because the other stop reasons can leave it incomplete or missing altogether.